**Which applications Claude for Government members have by default**

With default values in place, Claude for Government members can use Claude Desktop but not the Claude Code command-line tool or the add-in for Excel, Word, and PowerPoint. An administrator who wants to offer the command-line tool turns on the setting named **Claude Code**, and one who wants the add-in turns on **Claude for Microsoft 365**. Both switches sit beside the on-by-default **Claude Desktop** setting under **Product availability** on the admin portal's **Config** page.